**Q: The rightmodel workshop folder mentions tau-bench a lot. So eval-audit-and-sweep only works with tau-bench, and my pytest eval is out of luck?**

Your pytest eval is covered. The eval-audit-and-sweep skill, part of Anthropic's anthropics/cwc-workshops repository, describes its guidance as framework-agnostic and says it is applicable to any eval framework. Its description lists custom harnesses, tau-bench, inspect-ai and pytest-based evals as examples, and the list ends with "etc." The folder does include `references/tau2-bench.md`, which holds sweep specifics for tau2-bench, but tau-bench is only one of the frameworks the skill names. With a pytest-based eval, Claude reads your code and applies the same audit and sweep principles to it.